**Q: What has to be in place before my Google Cloud projects can send user profile IDs to Claude Models on Google Cloud (Google managed)?**

First, an organization to hold the user profiles, which represent your end customers. For the Google managed offering, that is an organization on the Claude API or, alternatively, one on Claude Platform on AWS. Second, links: every Google Cloud project that will send user profile IDs must be linked to the organization that creates the profiles. With three sending projects, you link all three. Third, once the links are made, tell your Anthropic account team which projects you linked. Choose the organization carefully, because you can't unlink a project yourself, and moving one requires your account team.